The engagement analysis step of `generate-account-plan`, a command in the Common Room plugin (partner-built, in anthropics/knowledge-work-plugins), tells Claude to pull all organization activity for the last 90 days, up to 50 activities. From that activity Claude identifies trends by answering three questions: whether engagement is growing, stable or declining, which contacts are most active, and which channels they are engaging through.